**AI Fluency for Scientists (beta): outcomes and projects**

AI Fluency for Scientists (beta), a Claude Academy course, teaches three abilities: getting help analyzing sensitive data without sharing the data, asking for answers you can check (with the code, assumptions and sources shown), and handing off a whole workflow while testing whether you can trust the result. Learners build three things: a workspace where Claude already knows their research, an agent that finds new papers in their field and reports every week, and a five-task benchmark that shows whether a new model is better at their work.